Lars leads tooling at a game studio on a Claude Team plan. His marketplace repository lists a plugin whose code sits in a second private repository, and he would rather not make it public. In a synced Claude organization marketplace (Team and Enterprise plans), a github.com plugin source can be private when it shares the marketplace repository's owner; organization sync fetches it through the Claude GitHub App. There is a tighter rule when that owner is a personal GitHub account and the marketplace was added on or after December 10, 2026: the source must also be in the marketplace repository itself. Both of Lars's repositories belong to the studio's GitHub organization, so his source qualifies. On an organization's GitHub Enterprise host, a source can be private if the organization's GitHub Enterprise App is installed on that repository.